Remembering a plant's setup, its rates and its unfinished work takes three private pages in the Claude for Manufacturing plugin, one per subject. The file `setup/plant-context.txt` sits on `Plant setup: <company>`, the file `setup/plant-rates.txt` on `Plant rates: <company>`, and `setup/open-work.txt` with the `inquiries/` and `sourcing/` folders on `Open work: <company>`. In Cowork the `mcp__claude-artifacts__*` tools do the reading and publishing, while Claude Code uses `Artifact`. If the `.txt` form of the setup or rates file is absent, an `.md` copy left on an older page is read in its place.